Naver Pay (네이버페이), coupons, email and overseas malls are among the things that a Cafe24 (카페24) store can have checked by one plugin in the Claude marketplace. The same listing also covers product options and inventory, order forms and shipping, pop-ups and application forms, and the measurement of conversions. These checks, as the listing describes them, come from Korean-language skills made by Automations.app and published as "카페24 매출·전환율 개선 스킬 - Automations.app."